**My understanding is that even with Anthropic's preference for a single commerce agent, a research-heavy job is still a fair use of a subagent. Right?**

Right. Anthropic's September 2, 2026 commerce agents guide says subagents earn their place when the orchestrator, the main agent, can call them as a tool for a narrow or self-contained task that would benefit from its own dedicated context window.

The common production example it gives is a deep-research subagent. That subagent searches and reads documents, writes and runs code, traverses data models, and hits dead ends. All of the work happens inside one or more subagents, and only a compact answer comes back to the orchestrator.